**Mac has the profile, still no organization sign-in in Claude Desktop**

*Q: Our Macs get two configuration profiles, one scoped to the user and one to the computer. The Claude for Government address is in the user one. Claude Desktop offers only claude.ai sign-in. Does it matter which profile holds the address?*

A: It does. On a Mac, Claude Desktop can show just the claude.ai sign-in screen, with no option for your organization, when `bootstrapUrl`, the key that points the app at Claude for Government, is missing from the computer-level profile. Since this Mac has both a user-level and a computer-level profile, copy all of your keys into the computer-level one. Afterward, fully quit Claude Desktop and reopen it.